**Terminal-only built-in commands can't run in non-interactive Claude Code sessions, so their names must be free for my plugin skills there. Can I name one `login`?**

A skill named `login` won't get the bare `/login` command. Only two names are released in non-interactive sessions: `help` and `feedback`. They aren't reserved for their terminal-only built-in commands there, so a plugin skill with one of those names keeps its bare command, meaning the form without the plugin prefix, such as `/help` or `/feedback`.

Every other terminal-only built-in's name stays reserved, and `/login` is one of them. The reservation holds even though the built-in command can't run in those sessions. Choose an unused name if you want a bare command.